**What is Claude told to write when my conversation gets compacted?**

*I'm new to this. I enabled `compact_20260112` without giving any prompt, and summaries appeared anyway. Is there one fixed prompt behind them?*

There is a default prompt, but it varies by model. Threshold compaction in the Claude Messages API (beta header `compact-2026-01-12`) replaces older context with a summary, and it uses the model's default summarization prompt whenever you leave `instructions` unset.

All of the defaults share a core. Each tells Claude to put its summary inside `<summary></summary>` tags and to include the information needed to carry on with the task in a future context window. One of the defaults explains that the raw history may not be accessible later, and it asks Claude to "Write down anything that would be helpful, including the state, next steps, learnings etc."